**Granting and removing inbox access in Zoom Contact Center**

Access to an inbox can be assigned to users or to queues through the Zoom Contact Center API. Giving users access is a POST to `/contact_center/inboxes/{inboxId}/users` (`assignInboxUsers`); DELETE on that path unassigns them (`unassignInboxUsers`) and GET returns the inbox's users (`listInboxUsers`). Queues follow the same pattern at `/contact_center/inboxes/{inboxId}/queues`, with `assignInboxQueues` for POST, `unassignInboxQueues` for DELETE and `listInboxQueues` for GET. These six operations belong to the Inboxes tag in the Zoom plugin from Anthropic's knowledge-work-plugins repository.